**Exercises with solutions: what goes in the next message?**

These problems concern a `claude-opus-5-6` agent on the Claude Messages API that uses async tools, which need no beta header of their own. A *running result* is a `tool_result` with `status: "running"`, a *late result* is a later `tool_result` for the same call, and the *wait tool* is what Claude calls when it has nothing to do until a result arrives.

**1.** A response stops with `tool_use`. It has a `server_tool_use` block with no result, a direct call to your slow `train_model` tool, and a wait call. An earlier async call has just finished.

*Solution.* Send a single `user` message with a running result for `train_model`, the earlier call's late result, and an immediate answer to the wait call. Sitting on the wait call would delay the server tool call.

**2.** Same situation, and the user writes "use the smaller dataset."

*Solution.* Store the text. As long as a server tool call, an MCP connector call, or a run of Claude's code is unfinished, the `user` message is restricted to `tool_result` blocks. Send the text after a response in which none of the three remains unfinished.

**3.** Through programmatic tool calling, Claude's code calls a tool whose job takes 20 minutes.

*Solution.* The code waits roughly 4 minutes, and the call can't be async. Within that time, return a final result stating that the job continues. Claude gets the output from a later tool call. Another call's late result can share the message.

**4.** A teammate attaches a late result to a `pause_turn` response and reports that the request succeeded.

*Solution.* Success proves nothing here, since the API accepts this. The agent's model might read the result as part of the other tool's output, tell the user, and wait. The result belongs after the next unpaused response.